Midway through a network-troubleshooting chat, Claude Fable 5.1 declines a message and Claude Opus 5 answers in its place. The developer of the help-desk tool expected an error or an extra charge for all the earlier reasoning in the history. Neither appeared, but the new answer doesn't draw on that reasoning.

This is the expected behavior on Claude Platform. No permitted fallback model can read the thinking of the model that declined, so Claude Opus 5 answers without what Claude Fable 5.1 had reasoned in its thinking blocks. The Claude API drops the blocks that a model can't read. It returns no error for them and doesn't bill them.

The unreadable blocks therefore need no cleanup for cost or error reasons. A retry that sends a fallback credit token must in fact keep them unchanged, because removing them fails the match.